"The leading R&D platform built for AI-first science" is a claim made on a Claude marketplace page, where R&D stands for research and development. That page also applies the label "best-in-class" to the platform's scientific AI. The platform so described is Benchling, and the wording comes from the listing for its Claude connector.